**Free route, firm limits: an apparent contradiction in grading Claude agents**

Two rules for evaluating an agent on the Claude API can seem to collide. One says the grader (the function that scores a run) should not dictate how the agent works. The other says it should count the agent's steps and tool calls. A file-reorganising agent shows why both hold.

The prompt reads: "Move the images into `assets/`, update at least three broken links, and leave `vendor/` alone."

One run moves the files individually, and another uses a single shell command. Both are valid. A grader that expects one exact tool-call sequence, wording or intermediate step would fail one of them for solving the task differently. Its job is to confirm that the result is correct and appropriately grounded.

Limits are a separate matter, because they say nothing about which route to take. The end-state check begins with success: the expected files and values are present, and, where the task has them, tests pass and the diff applies cleanly. It then verifies restraint, confirming that `vendor/` is unchanged and that step and tool-call counts are within budget. Many different trajectories fit inside those bounds.

The thresholds must also match the prompt's wording. "At least three" includes three, so a grader that passes only four or more penalises a model that did what it was told. Had the prompt requested an explanation of the changes, a grader that checked only the link count would drift from it in the same way. This agreement between prompt and grader applies to every grader type: exact match, unit test, end-state check and LLM judge.